**Q: What is the Modal example in claude-quickstarts, and how many pieces does it have?**

The Modal demo lives in Anthropic's anthropics/claude-quickstarts repository under `managed-agents/self-hosted-sandboxes/modal/`. It runs managed-agent sessions in Modal Sandboxes, giving each session a Sandbox of its own, and a webhook from Anthropic is what starts them. The demo consists of two Python files. The first, `modal_sandbox_webhook.py`, is a Modal app that receives the webhook and starts a Sandbox for each session it claims from the self-hosted environment's work queue. The second, `sandbox_runner.py`, runs inside each Sandbox and services that one session's work.